A city transit agency's contractor generates long driver route books and wants to save progress to a database whenever Claude runs out of room, so that another worker can pick up the job later.

Resumable Messages (beta, header `resumption-2026-10-08`) fit, driven by hand instead of by the SDK's automatic resuming. The application sends a request with `"resumption": {"type": "enabled"}`, then returns each paused response's token in a new request until the turn ends. A saved token expires after 24 hours.

Some checks come first, and they hold even when the SDK resumes automatically. On the Claude API, credentials can come from an interactive CLI sign-in or another supported credential. On a cloud platform, use its own credentials and learn its rules. If the client limits the time of a whole request, set that timeout to the server timeout or higher. SDK users should also learn the SDK helper rules.